Forty minutes after a teammate revoked an encryption key, the subtitle-translation service at a film festival is still answering normally. The developer on duty concludes that the key must not have mattered.

It is too early to say. On Claude Platform, when a customer-managed key that has already taken effect is revoked or disabled, requests can keep succeeding for up to an hour. After that, requests to the workspace fail. The quiet forty minutes fall inside that window, so the developer should treat the revocation as an outage in the making and start recovery now.

Such keys are used with Enterprise Frontier Safeguards (EFS, in beta) and on Anthropic-managed storage. Attaching one is permanent, and it also turns off some features, so a team should check that list before attaching a key to any workspace.